**Does every link between an AWS account and Anthropic start in the Verification Portal? A colleague says some start on the AWS side.**

Your colleague is right. The standard way to link a cloud account starts in Anthropic's Verification Portal, where you enter the account's ID. To get Enterprise Frontier Safeguards (EFS) or zero data retention (ZDR) on Amazon Bedrock, you start the link from AWS instead.

The route depends on what you're after:

- **EFS:** follow the procedure "Enterprise Frontier Safeguards on Amazon Bedrock".
- **ZDR for your end customers:** follow the procedure "Set up ZDR for your end customers".
- **ZDR for your company's own use:** ask your Anthropic account team how to start.